Reaching straight for the most capable Claude model open to all customers, Claude Fable 5.2, is not how most workloads begin, nor how the capability-first approach (a highly capable model first, efficiency afterward) begins. The starting model in both cases is Claude Opus 5.6, designed for long-running agentic coding and knowledge work. In the capability-first steps, the condition for moving up is that Claude Opus 5.6 evals, run with effort set to `xhigh` or `max`, remain short of requirements on demanding reasoning or long-horizon agentic work.